Marketing's email replies from Claude started working after the gateway admin, Kofi, added a new model, but the sales team's still fail. Both teams go through the same LLM gateway, the company service that forwards requests to a model provider, each with its own key.

Kofi's gateway, which uses `gateway_api_format: anthropic`, limits each key or team to a list of models. Serving a model isn't enough for Claude for Outlook in that setup: the model ID has to be on the list for the users' tokens too. Some gateways return HTTP 401 when a key or team isn't allowed to call the model, and logging out doesn't help then, while it deletes saved Outlook conversations.

He adds `claude-opus-5`, the ID for Claude Opus 5, to the sales key's list. Outlook supports Claude Opus 4.7 or later and Claude Sonnet 5 or later.